# Scenario: three linked organizations, one acceptance of the ZDR terms

A software company builds on Claude and plans to offer zero data retention (ZDR) to its own customers, called end customers. It has three organizations linked in Anthropic's Verification Portal: A and B on the Claude API, and C on Microsoft Foundry. None of them is HIPAA-ready.

**Where to accept.** The Platform Zero Data Retention terms are accepted a single time, in A or B, because acceptance has to happen in an organization on the Claude API. It then extends to each linked organization that is set to **Customer use** and isn't HIPAA-ready. C runs on a cloud platform, so the company asks its Anthropic account team to check C's setting.

**Who accepts.** Dana is an admin of A only. Lee is an admin of A and B, but not of C. Lee can accept and Dana can't. The accepting person needs admin rights in every linked organization, with three exceptions: those on Claude Platform on AWS, Claude Models on Google Cloud (Anthropic managed), or Microsoft Foundry.

**What to look at first.** The company wants to separate eligible traffic from other traffic by workspace, which requires Legacy ZDR. An admin opens the Data retention page in the Claude Console (platform.claude.com/data-controls/retention) and reads the setting of a new workspace. Without Legacy ZDR, workspaces have standard data retention, and Lee's acceptance alone wouldn't change it. In that case, the company asks its account team about getting Legacy ZDR before it separates any traffic.

Timing matters too: accepting the terms too early can give ZDR to end customers who aren't eligible, so Lee reads Anthropic's guidance on separating eligible traffic before accepting.